**Q: Created the access boundary policy. Claude Tag uses direct grants, no service account. Where do I attach it?**

Bind the Principal Access Boundary policy to the workload identity pool's principal set. That set holds all identities in the pool, and in a Claude Tag Google Cloud connection without a service account, Claude acts as the federated identity from that pool.

Binding requires `roles/iam.principalAccessBoundaryUser` on the organization plus a role for the principal set. After that, Google Cloud blocks covered permissions, meaning those it lists for the policy's enforcement version, on resources that none of the identity's policies include. A connection where Claude acts as a service account binds elsewhere, to the principal set of the service account's project.